**Finding where to register an Azure key on Claude Platform**

Looking at the Data retention page of the Claude Console and seeing nowhere to add a customer-managed encryption key (CMEK)? Switch the dropdown menu at the top to **Organization**. From there the sequence for an Azure-hosted key is short: click **Add key**, supply a **Display name**, select **Azure Key Vault** as the provider, then **Continue**. The part of the page that holds these controls is named **Encryption keys**.